**Project tag missing or outdated in a report: causes other than timing**

A project tag (Claude Admin API, beta) can appear in a report with its previous value or with no value even when nobody has changed it recently. Three causes are worth checking in that case:

* The usage came before the tag.
* The usage has no project.
* The project was upgraded.

A recent change is a separate case, handled by checking the report again later.